A robotics-kit company is moving its cloud accounts from Amazon S3 to Google Cloud Storage. Its assembly-help agent has months of uploaded wiring diagrams, and the developer assumes that once the server points at the new bucket, the old one can be emptied and closed.

The old bucket has to stay. On a self-hosted Claude Managed Agents server, the Files API (in preview) keeps each file's contents in a file store, either a bucket or, for servers on one host, a directory. Files stay in the first store that held them, so the existing diagrams remain in Amazon S3 after the change.

The operator keeps the earlier bucket and leaves the server's access to it in place, because the server can still read an earlier bucket that it has access to. A database backup is no substitute, since it doesn't include file contents.